**The `$project` stage after vector search**

`$project` is the second stage of the MongoDB aggregation pipeline in the March 2024 Claude Cookbook tutorial on building a RAG system with Claude and MongoDB. Following `$vectorSearch`, it formats the results: `_id` and `embedding` are each set to `0` to exclude them, and a `score` field is added that carries the search score from `vectorSearchScore`. The Python code is:

```python
{
    "$project": {
        "_id": 0,
        "embedding": 0,
        "score": {"$meta": "vectorSearchScore"},
    }
}
```